When a `bash` command or another tool produces a very long result, the model may see only a shortened preview and a file path. The complete result is still available: it has been saved to a sandbox file that the model can open and read. This is how Claude Managed Agents (beta) automatically handles any tool output exceeding 100,000 characters, roughly 25,000 tokens.